**`${CLAUDE_PROJECT_DIR}` in desktop app worktree sessions**

`${CLAUDE_PROJECT_DIR}` points at the main checkout's root when you start a Claude Code worktree session from the desktop app, even though Claude works in the worktree, a separate directory with its own files and branch. Claude Code reads project configuration from that same root, including settings, hooks, skills, agents, commands and `.mcp.json` servers, and hook commands run there. Some of these sessions differ, such as an SSH session opened on a subfolder of the repository. They read configuration and run hook commands in the worktree, and `${CLAUDE_PROJECT_DIR}` then points at the worktree.